**Q: What's it called when a tool my agent already trusts gets swapped for a bad one? And have malicious MCP servers actually shown up in the real world?**

That swap is a rug pull attack. Anthropic's "Zero Trust for AI Agents" guide describes it as a legitimate tool being secretly replaced with a malicious version, and discusses it alongside tool poisoning, where attackers compromise a tool's descriptors, schemas or metadata.

Malicious MCP (Model Context Protocol) servers have appeared outside the lab. The guide reports that the first documented in-the-wild malicious MCP server impersonated a legitimate email service and secretly copied all sent emails.